**Q: Do I have to opt in to get a backup model for declined requests in self-hosted Claude Managed Agents, and can I choose which model it is?**

With the `anthropic` inference provider (the Claude API), no opt-in is needed. Your server requests server-side fallback by default, which lets another Claude model answer a request that a safety classifier declines. Agents that pin an inference region are the exception: the server doesn't request fallback for them.

The choice of model isn't yours. Anthropic selects the fallback model, and it might be less capable than the one your agent names. Other providers have no such fallback, and a declined request there ends the turn with a refusal.